**Beta features are usually opt-in. Is that true for dynamic workflows on self-hosted Claude Managed Agents?**

Not for this one. Dynamic workflows are a beta feature, but a self-hosted Claude Managed Agents server has them on by default, and they stay enabled unless you turn the feature off. That's the opposite of features such as MCP servers and web tools, which are off after installation until you set them up.

The default deserves a deliberate decision because of where the code runs: dynamic workflows run agents' scripts inside your server. Decide whether you want to keep the feature on.